**One Slack channel, different Claude organizations**

Picture an Enterprise Grid where two Slack workspaces share a channel, and each workspace is paired to its own Claude organization. Neither organization's settings cover the whole channel, so Claude Tag won't respond in it. Changing **How should Claude work in channels with guests**, even to **Full access**, has no effect, and no other scope setting helps either. Admins can recognize this case by its refusal, which says the channel is "shared among several Claude workspaces" and that Claude cannot respond there.